**What to do after learning that events may be missing**

An on-call assistant built by Mei keeps a list of open incidents from the alerts it receives. One morning it is told that alerts may have been skipped, and she wonders whether the list can still be trusted.

The MCP Events extension (Model Context Protocol SEP-3415, created 2026-10-05, status Final) flags this case with `truncated: true`, meaning delivery started later than the supplied cursor, the opaque position a client resumes from. Clients SHOULD treat it as a possible gap and SHOULD persist the fresh cursor returned with it. Because Mei's list matters, her assistant can fetch authoritative state again with tools.

One exception applies. Some event types do not support replay, and their `cursor` is always `null`. For those, `truncated` SHOULD be `false` and clients SHOULD ignore it, since there is no position to have advanced past.